`/dd-prep` is a slash command in the private-equity vertical plugin of Anthropic's GitHub repository anthropics/financial-services. Its job is to get the user ready for a diligence meeting or an expert call. The command file, `plugins/vertical-plugins/private-equity/commands/dd-prep.md`, opens with frontmatter that gives the description and hints at two arguments, a company name followed by a meeting type:

```
---
description: Prep for a diligence meeting or expert call
argument-hint: "[company name] [meeting type]"
---
```